**`follow_session` sets the lifetime of the session tool runner**

`follow_session` is a name for the event loop that a developer writes next to the Claude Managed Agents session tool runner (`client.beta.sessions.events.tool_runner`, Python SDK, beta). The statement after it cancels the runner's task:

```python
running = group.create_task(runner.until_done())
await follow_session(client)
running.cancel()
```

Whenever `follow_session` returns, the runner ends with it. A stream may fail or close before the turn is over, so the function has to reconnect rather than return in that case. It should come back only after reading a status that ends the turn.